A university IT developer had two tickets open for a Windows office-hours app. In one, a lecturer's camera indicator never changed after joining. In the other, the app had behaved erratically since last week's update.

The Zoom plugin's Video SDK Windows preflight runbook, in anthropics/knowledge-work-plugins, covers both in its fast decision tree for Zoom Video SDK apps. When media state is stuck, the likely cause is a listener binding or ordering issue, or a permission or device problem. When behavior is inconsistent after an update, the likely cause is a wrapper/native SDK version mismatch.

For the first ticket, the developer checks that event listeners are registered at initialization, as the runbook's lifecycle order specifies, and then looks at permissions and the device. For the second, she compares the wrapper's version with the native SDK's version.